Traditionally, requirements are gathered by committee, distilled through workshops and sign-offs, and written up by hand; analysts then write a spec that designers parse. Anthropic proposes replacing the first step with intent.md, a human-readable and machine-actionable file in which Claude captures pain points synthesized directly from the sources. The second step becomes a single working session with an agent that covers both requirements and design, following standards encoded as skills and versioned in git. These are the Plan and Design stages of Anthropic's AI-native SDLC (software development lifecycle) playbook.